**Bash permission rules in Claude Code 2.1.113**

Bash permission rules received three security changes in Claude Code 2.1.113 (April 17, 2026). Deny rules began matching commands wrapped in `env`, `sudo`, `watch`, `ionice`, `setsid` and similar exec wrappers. `Bash(find:*)` allow rules stopped auto-approving `find -exec` and `find -delete`. On macOS only, `/private/{etc,var,tmp,home}` paths began to be treated as dangerous removal targets under `Bash(rm:*)` allow rules.